**The `ui://` scheme**

`ui://` is the URI scheme used for the UI resource of an MCP App, an interactive application built on Model Context Protocol tools and resources. The scheme tells hosts that the resource is an MCP App resource. Whatever path follows it is arbitrary, so developers can organize it in the way that makes sense for their app. A TypeScript server for an app that shows the server time might declare:

```typescript
const resourceUri = "ui://get-time/mcp-app.html";
```